A game studio's producer, Tomás, commissioned a set of character illustrations and plans to adapt them for a sequel. The artist's contract says the studio may "use" the artwork. He asks the studio's lawyer whether that one word allows the changes he has in mind.

The `/ip-clause-review` skill in Anthropic's claude-for-legal repository (ip-legal plugin) raises this point in its cross-clause consistency step. It notes that a license to "use" a deliverable is narrower than a license to "use, modify, and create derivative works." For that reason it tells Claude to check whether the license grant matches the scope of what is actually being licensed.

If it is unclear whether the chosen words achieve the intended allocation, the skill has Claude flag the clause for attorney review and state the factors cutting both ways. The studio's lawyer then decides.